Contacting your Anthropic account team and writing a response file are the two ways to answer a Safety Notice, a message that Anthropic sends in Enterprise Frontier Safeguards (beta). The notice's kind decides which one applies. If Anthropic is asking for your findings on a Safety Case, write that case's response file; such a notice has `kind.type` set to `response_requested`. If Anthropic is asking you something, go to the account team; that notice has `kind.type` set to `question`.